**Q: Claude Code on Amazon Bedrock behind our proxy complains about an unexpected content-type and quits without retrying. Bug?**

It's deliberate. Claude Code v2.1.208 or later doesn't retry an Amazon Bedrock streaming response that arrives with an unexpected content-type. The cause of that error is a gateway or proxy rewriting the response, and it would rewrite the retry in the same way, so another attempt would hit the same failure.

This makes the error different from transient failures, which Claude Code retries up to 10 times with exponential backoff. The place to look is the gateway or proxy between Claude Code and Amazon Bedrock. The no-retry handling requires v2.1.208 or later.